**Does the org export contain the content of our artifacts?**

*I've heard exports include an artifact's saved data, so I assumed the full contents and version history come along too. Correct?*

That assumption is wrong. A Claude organization data export, which Primary Owners of Team and Enterprise plans run, lists artifacts as links. It leaves out their text, files, saved data, comments, and earlier versions, as well as any files uploaded to artifacts. What you heard about saved data has some basis: Anthropic is in the process of removing artifacts' saved data from exports, and until that change reaches your organization, your export may still contain it.